**Q: I'd expect an AI-drafted morning note to stay neutral and just recap headlines. Is that how Anthropic's morning-note skill is written?**

It is written the opposite way. The morning-note skill in anthropics/financial-services tells Claude to be opinionated, on its view that "morning notes that just summarize news without a view are useless." Two related instructions shape what gets emphasis. Claude is to lead with the most important thing and not bury the headline. It is also to distinguish actionable events, such as earnings and M&A, from noise, such as minor analyst notes and non-events. These opinions remain draft analyst work product that a qualified professional reviews, as the repository's README states.